An empty inventory, then three oak_log, then oak_planks: those three readings of `curl -s :8088/state | jq .inventory` show that the Minecraft bot works end to end. The first is taken after launching the server and bot and allowing 30 seconds for the world to generate and the bot to spawn. The second follows `mine_block` with `{"name":"oak_log","max":3}`, and the third follows `craft_item` with `{"name":"oak_planks"}`. Together they form the acceptance test of the Agent Battle bot server in anthropics/cwc-workshops.